Whether the stored server certificate really came from the stored certificate authority (CA) is the first question when a Claude Enterprise MCP tunnel on Docker Compose moves to a CA that setup added. You answer it on the first host, in the install's deployment directory, with OpenSSL 3. Output other than `OK` means you revoke nothing. The repair covers research preview tunnels only from release 3.0.0, and its check is `openssl verify`:

```bash
sudo openssl verify -no-CApath -no-CAstore -CAfile data/ca.crt data/tls.crt
```